**What cross-app mode in Claude for M365 does not do with files**

Cross-app mode, the Claude for M365 feature that coordinates the Excel, PowerPoint, Word, and Outlook add-ins, does not let Claude create, open, close, or switch files directly. The files involved must already be open, the add-ins must be open too, and working across apps must be turned on. The setting is called "Let Claude work across files"; Pro and Max plans have it on by default, while Team and Enterprise plans default to off. A direct Claude account sign-in is required.